**Neither pass nor fail**

Anthropic's daily check of a customer-owned storage bucket sometimes ends without a verdict, for example after someone edits or deletes an IAM role that gives Anthropic access. Until a check reaches a result, the storage events of Claude API organization webhooks (beta), `external_storage.failed` and `external_storage.recovered`, might not arrive, and `status.healthy` keeps its earlier value. Those roles are the thing to inspect. The symptom in the Admin API is a timestamp that no longer advances: `status.last_checked_at`.